An editor named Colette tries to bring her claude.ai history into Claude Desktop on third-party (3P) and gets **Your claude.ai export didn't import** with `IMPORTER_EXIT` printed under it. She concludes the export is corrupt and is about to delete it.

She should keep it, because a claude.ai export can still be valid when this happens. The import wizard shows a code, such as `IMPORTER_EXIT`, when an import fails and it has no specific message for the cause. The code comes with one of three messages: **Import failed**, **Your claude.ai export didn't import**, or **Couldn't import this export**. For people who can import only by signing in to claude.ai, the message asks them to sign in and fetch the export again. Colette should note the code, since her administrator will want it if the import still fails after a retry.